**The three permission choices for MCP tools in Terraform**

Three options exist for an MCP tool's permissions on a Claude Managed Agents agent defined through the Anthropic Terraform provider: `always_allow`, `always_ask` and `auto`. All are optional attributes, and none carries fields of its own in the schema. The same set is available at the server level, in `default_config`, and at the level of one tool, in `configs`. At either level of a `tools.mcp_toolset` entry on `anthropic_beta_agent`, the attribute that holds them is `permission_policy`.

```terraform
mcp_toolset = {
  mcp_server_name = "my_server"
  configs = [{ name = "my_tool", permission_policy = { always_allow = {} } }]
}
```